`docker compose logs sandbox` prints the log of the workers in a self-hosted Claude Managed Agents Docker Compose stack. Workers run each session in a sandbox container of its own, where the agent's tool calls execute.

```bash
docker compose logs sandbox
```

Check this log when an agent replies but its tool call never finishes, since that symptom can mean no worker is polling the environment.